The one person who manages encryption at a landscaping franchise is away for two weeks, and the developer of an internal crew-scheduling assistant wonders whether the launch has to wait.

It doesn't, if the workspace will run Enterprise Frontier Safeguards (EFS, in beta) on Claude Platform on AWS. EFS requires your own bucket, but a customer-managed key, meaning an encryption key you create in AWS KMS, is optional. Leave the workspace without one and it uses an Anthropic-managed key. The developer can connect the bucket, select the **Enterprise Frontier Safeguards** card and the storage on the Data retention page, and save.

If the team does want its own key, it selects that key under the workspace's **Encryption key** setting. The attachment is permanent and turns off some features, so read the limitations of customer-managed keys before saving.